Operational data, in the context of Claude deployments hosted on Azure in Microsoft Foundry, is data such as safety classifier scores, identifiers, and usage and billing data. When it contains no prompts or completions, it is stored on Anthropic's systems outside Azure. This differs from how the "Hosted on Azure" option treats prompts and completions themselves, which Anthropic processes on Azure infrastructure.